When a formatting rule lands on a document's first section and the remaining sections stay untouched, the prompt may have left the rule's reach unstated. Write the reach into the instruction itself, as in "Apply this formatting to every section, not just the first one". Explicit scope is the way to get broad application from Claude Opus 4.8, which does not generalize instructions across items silently.